Ask one question of every slow tool before exposing it to claude.ai: what happens if this runs a second time? Consider a tool on a private Model Context Protocol (MCP) server that rebuilds a search index over a long stretch. If the call is cut off partway and then issued again, the repeat should do no harm. Interruptions are possible on calls that travel through a Claude Enterprise MCP tunnel, which is why its best practices say to make long-running tools safe to repeat.